**How should my client react when tags can't be read?**

*I planned to look for a per-session error field in the response and carry on.*

Plan for a request-level failure instead. Tags are the labels, such as a cost code, that users in eligible Claude Enterprise organizations set on local Claude Code or Cowork sessions, and the Claude Compliance API returns them from the local session list, retrieve, and messages endpoints. When the API can't read the tags of even one session, the entire request comes back as a 503 error rather than a partial result.

The fix on your side is to retry the request with backoff.